**I'm new to the Claude C# SDK. My call to `Messages.Create<ContactInfo>()` went through fine, but where did my `ContactInfo` object end up?**

It lives on the response's content blocks. With structured outputs, Claude returns schema-shaped JSON in a text block, and the C# SDK parses each text block into the type that you passed to `Create<T>()`. Call `block.Parsed()` on the blocks in `response.Content`, filter to your type, and take the first match:

```csharp
var response = await client.Messages.Create<ContactInfo>(new MessageCreateParams
{
    Model = Model.ClaudeOpus5_6,
    MaxTokens = 1024,
    Messages = [new UserMessageParam { Content = "Extract the name: John Smith wants a demo." }],
});

if (response.Content.Select(block => block.Parsed()).OfType<ContactInfo>().FirstOrDefault() is { } contact)
{
    Console.WriteLine(contact);
}

public record ContactInfo
{
    public string Name { get; set; } = "";
}
```

`OfType<ContactInfo>()` keeps only values of your type, and the body of the `if` runs only when one was found.